**Why a provider bill shows no individual developers**

An administrator reading the provider's bill for traffic from a Claude apps gateway may find all spending listed under one credential, with no developer identified. This is the default behavior: whoever sends a request, the gateway forwards the inference using the same shared upstream credential, so that credential is what the provider bills. For gateways running against Amazon Bedrock, the feature that alters this is per-developer AWS cost attribution.